A theater's stage-management assistant places a 100,000-token annotated script ahead of each question to Claude Fable 5.2. The developer wants to store that prefix for reuse and asks what storing it costs for a short period versus a longer one.

Putting content into the prompt cache is billed as a cache write, and the price depends on the cache duration. Claude Fable 5.2 and Claude Mythos 5.2 share the same rates: $10 USD per million tokens for the 5-minute cache and $16 USD per million tokens for the 1-hour cache. For comparison, base input is $8 per million tokens.

One write of the 100,000-token script costs $1.00 with the 5-minute cache or $1.60 with the 1-hour cache. Later cache reads on these two models cost $0.20 USD per million tokens.